Backfilling is part of setting up a handler for user profile enforcement on the Claude API. Restrictions and bans opened ahead of your endpoint's registration, or ahead of Anthropic enabling event delivery for your organization, remain visible on profiles but never trigger `user_profile.enforcement_action_opened` (an organization webhooks beta event whose delivery isn't live). A profile list filtered with `enforcement_status[]=restricted` and `enforcement_status[]=banned` surfaces them. Don't stop at an empty page or one shorter than `limit`; the list ends when `next_page` is `null`.